Aisha, a graduate student in ecology, has taken over a labmate's analysis project. It contains a notebook of code and results, a settings file that ends in .yml, another that ends in .toml, and sensor records exported as XML. Before she asks Claude to help her make sense of the project, she wants to know whether it can read these less familiar files.

It can, according to Anthropic's Claude product overview page. Under "data and config", meaning files that hold structured data or program settings, the page lists YAML (.yaml, .yml), XML (.xml) and TOML (.toml). Under notebooks it lists Jupyter notebooks (.ipynb). Aisha's .yml settings file counts as YAML, since both extensions are named, and her .toml file, the XML records and the .ipynb notebook are each covered as well.